A caller who knows a workspace's Slack identifier and wants the matching Claude Tag workspace can get three outcomes from the Claude API. The `data` field contains the workspace if it has been set up. An empty `data` means it has not. A 404 comes back for a workspace that belongs to a Slack Enterprise Grid the organization has connected, for as long as that workspace remains not set up. The lookup is made by passing `slack_workspace_id` to the beta List Slack Workspaces endpoint, `GET /v1/organizations/claude_tag/slack_workspaces`.